# Troubleshooting: Getting Started with Claude Cowork

Claude Cowork takes on multi-step tasks across your files and connected tools. These entries cover questions that come up in the first sessions.

**My home page has no Cowork tab.**
After you sign in to the Claude desktop app or claude.ai, select the Cowork tab if one appears on the home page. When it does not appear, simply begin a new conversation.

**I am on claude.ai and want Cowork to use files on my computer.**
Switch to the Claude desktop app, which is the one to use whenever the work involves files stored on your computer.

**I finished setup, but a tool I need is not connected.**
Open **Customize** in the sidebar and add more connectors there.

**I want to see plugins other than the one I installed.**
A plugin packages skills, connectors, and slash commands for a role. Setup installs one matched to the role you picked, and you can browse all plugins in Cowork.

**I do not know which commands my plugin gave me.**
Type `/` and Cowork shows the slash commands that your plugin installed.

**I do not see the Set up Cowork banner.**
That banner is shown to new users, and it starts the same flow as the `/setup-claude` skill. Run the skill in a new conversation anytime you want to revisit setup:

```
/setup-claude
```